**We were already on the Claude Code and Cowork (local mode) HIPAA setup, and I still see a HIPAA label. Does that prove we've moved to the unified configuration?**

It doesn't. For an organization that was already on the Claude Code and Cowork (local mode) configuration, an older HIPAA label doesn't confirm the move.

Open Organization settings > Data and privacy in your Claude Enterprise organization and check that it shows the unified HIPAA configuration as applied. That page is where you confirm it. Until it does, and until the other applicable checks pass, keep protected health information (PHI) out of the newly covered features: unified Claude (chat and Cowork combined), Claude Code cloud sessions, cloud scheduled tasks, and Remote Control.